A shell reused from other Anthropic work can make `ant` stop with an error, or use another credential over the Google Cloud settings, when the target is Claude Models on Google Cloud (Anthropic managed). Errors arise, for instance, from a nonexistent profile or an incomplete group of federation variables. If more than one credential is present, a note from the CLI names the one used. Remove any API key and authentication token, omit `--profile`, and clear these:

```bash
unset ANTHROPIC_PROFILE ANTHROPIC_FEDERATION_RULE_ID \
  ANTHROPIC_ORGANIZATION_ID ANTHROPIC_SERVICE_ACCOUNT_ID \
  ANTHROPIC_IDENTITY_TOKEN ANTHROPIC_IDENTITY_TOKEN_FILE
```